# How to Check an "invalid access token" Error in Zoom Chat API Calls

The team-chat skill of the Zoom plugin, a partner-built Claude plugin in Anthropic's knowledge-work-plugins repository on GitHub, keeps an API reference with a short checklist for "invalid access token" errors. The steps below apply that checklist to a failed attempt to send a chat message.

**Identify the call.** The reference lists two endpoints for sending messages. A message sent through the Zoom Team Chat API, which operates at the user level, goes to:

```
POST /v2/chat/users/me/messages
```

A bot message sent through the Zoom Chatbot API, which operates at the bot level, goes to:

```
POST /v2/im/chat/messages
```

**Work through the three checks.** When a call returns an "invalid access token" error, the plugin's reference says to look at these items:

1. **App type.** Determine whether the app is a General App using OAuth or another type. The reference words this check as "General App OAuth vs others".
2. **Scopes.** Review the scopes, meaning the permissions involved in the call.
3. **Re-consent.** Find out whether the user consented again after the scopes changed.

As an example, suppose a developer changes an app's scopes and then sees "invalid access token" on `POST /v2/chat/users/me/messages`. The developer confirms the app type and reviews the scopes. Because the scopes were changed, the third item applies directly, and the developer checks whether the user re-consented after that change.